While testing a video transcoding assistant, an engineer finds an odd tool result in the conversation: `Error: Tool 'wait' not found`. She had been trying to let Claude continue while a long encode finished, and her next idea is to have the encode function report that the job is still running.

Her app uses the beta SDK tool runner, which automates the tool call loop. The `wait` call belongs to async tools, the Messages API feature that lets Claude keep working while a slow tool runs. Because the runner doesn't support that feature, it answers a call to the wait tool with its error for an unknown tool, such as the message she saw.

Her fallback won't work either, since a tool function in the runner can't return a result that says the tool is still running. Async tools require writing the loop by hand.